# Security and isolation in Claude Code cloud sessions

A Claude Code cloud session runs on cloud infrastructure. By default, its shell commands and file edits execute in an isolated virtual machine (VM) that Anthropic manages. An organization can instead route sessions to a self-hosted environment, in which case they run on the organization's own infrastructure, and that deployment is responsible for isolation and network egress. The three protections described below belong to Anthropic-hosted environments.

**Network access.** Traffic from the session's VM is limited by default, and network access can also be disabled. Disabling it does not seal the VM completely: Claude Code can still communicate with the Anthropic API, and this may allow data to exit the VM.

**Git credentials and signing keys.** These stay outside the sandbox. A proxy authenticates on the session's behalf, using scoped credentials. Self-hosted environments work differently, because there the deployment itself supplies the git credentials.

**Network secrets.** A cloud environment is the saved configuration that controls a session's network access, environment variables, and setup scripts. Keys added to an Anthropic-hosted cloud environment as network secrets are stored outside the sandbox. They get attached to matching requests only after those requests have left the session. A self-hosted environment has no network secrets.

The last two mechanisms share a pattern. In both, the sensitive value is held outside the sandbox where commands run, and authentication is handled there on the session's behalf.

Cloud sessions are available on Pro, Max, Ultra, and Team plans, and to Enterprise users whose seat includes Claude Code.